An operations lead at a catering business runs a scheduled Terraform job and wants it to notice when a stored document of supplier notes has changed. She has no use for the text itself and would rather not fetch it on each run.

The `anthropic_beta_bedrock_memory` data source in the Anthropic Terraform provider (public beta) supports this. It represents a memory, a text document inside a memory store. Two read-only attributes are always set, whatever the `view` argument says: `content_size_bytes`, a Number giving the size of the memory's `content` in UTF-8 bytes, and `content_sha256`, a SHA-256 digest of that content. With `view` set to "basic", `content` is `null`, and she compares those two values from run to run.

```hcl
data "anthropic_beta_bedrock_memory" "suppliers" {
  memory_store_id = "memstore_..."
  memory_id       = "mem_..."
  view            = "basic"
}
```